A physics homework helper runs Claude Sonnet 5.5 in Microsoft Foundry, and its developer wants Claude to run small calculations as code. Those requests come back with `400 Bad Request`. The deployment uses the Hosted on Azure option, which does not support code execution. Deployments under the other option, Hosted on Anthropic, do support it, and Claude Sonnet 5.5 is offered under both.

The hosting option is chosen when a deployment is configured, so changing it means replacing the deployment:

1. Create a new deployment of the Hosted on Anthropic version of Claude Sonnet 5.5.
2. Change the application so that the `model` parameter carries the new deployment's name.
3. Once traffic has moved, delete the old Hosted on Azure deployment.

The same three steps apply in the opposite direction, from Hosted on Anthropic to Hosted on Azure.